Encrypting Claude data with an organization's own key has trade-offs: some things in Claude are disabled or behave differently, and limitations apply. An eligible Enterprise or Claude Platform organization weighing the option can find those changes, the list of encrypted data, the limitations, and a setup guide per cloud provider in the Claude API Docs. The page to open is titled "Customer-managed encryption keys", after the feature it describes, CMEK.